A recipe-planning app sends its requests to Claude through Amazon Bedrock, and its release checklist has a line for Anthropic's enterprise safeguards. The developer wants a simple test for ticking it off and proposes reading the status that Bedrock displays.

That test gives the wrong answer for Enterprise Frontier Safeguards (EFS), which is in beta on Bedrock. Bedrock can show EFS as `enabled` before EFS is live. EFS starts working only when the company connects an Amazon S3 bucket that it owns. Before that point, copies of prompts and responses sit in storage that AWS manages, which isn't EFS.

A better checklist item is "our own S3 bucket is connected." The steps for storage are in AWS's setup guide at https://docs.aws.amazon.com/bedrock/latest/userguide/anthropic-efs-enterprise-data-controls.html.